How does PHP code tell whether a piece of Claude's reply is text? The Anthropic PHP SDK quickstart checks the object's class. A Messages API response exposes its pieces, called content blocks, on the `content` property. For each of them the script tests the class first and reads the `text` property only after the test passes, appending `PHP_EOL` for a line break. The class being tested for is `TextBlock`, from the `Anthropic\Messages` namespace.

```php
foreach ($message->content as $block) {
    if ($block instanceof TextBlock) {
        echo $block->text . PHP_EOL;
    }
}
```